A coach for a high-school math team has a proof of a hard competition problem that checks out, but it reads like a lab notebook. She keeps editing it and cannot bring herself to cut the detours that led her to the answer.

The math-olympiad plugin, in Anthropic's claude-plugins-official GitHub repository, handles this with a presentation pass, described in its reference file `presentation_prompts.md`. The pass happens only after a proof has been verified correct. At that point a fresh agent, one "who didn't sweat through the discovery," takes the proof and finds the cleanest way to say it. The file gives the reason in one sentence: "The discoverer is too attached to the scaffolding." The coach can install the plugin with this command:

```
/plugin install math-olympiad@claude-plugins-official
```